For a city's bus network, a contractor is building a TypeScript helpdesk that turns terse service alerts into friendly rider notices. The transit agency pays for everything through AWS, so the contractor needs a way to reach Claude with AWS authentication and billing.

Claude in Amazon Bedrock fits, and the TypeScript package is `@anthropic-ai/bedrock-sdk`, installed with `npm install @anthropic-ai/bedrock-sdk`. Its `AnthropicBedrockMantle` client takes the region as `awsRegion` and targets the `bedrock-mantle` endpoint:

```typescript
import { AnthropicBedrockMantle } from "@anthropic-ai/bedrock-sdk";

const client = new AnthropicBedrockMantle({ awsRegion: "us-east-1" });

const message = await client.messages.create({
  model: "anthropic.claude-opus-5-5",
  max_tokens: 1024,
  messages: [{ role: "user", content: "Rewrite for riders: Route 9 detour." }]
});

const textBlock = message.content.find((block) => block.type === "text");
if (textBlock) {
  console.log(textBlock.text);
}
```

The AWS account must have Bedrock model access enabled for the model named in `model`.